**`anthropic_workspace_member` and organization roles**

`anthropic_workspace_member` suits some organization roles and not others. In the Anthropic Terraform provider, use it for people whose organization role is something like user or developer. Leave organization admins and billing members out: they have a role in every workspace already, and the API rejects a request to add them to a workspace just as it rejects a request to remove them.